A secret written into a Claude Managed Agents memory store (public beta) is captured in the snapshots, or memory versions, that record each change. The remedy is to delete the memory and redact the affected versions. Redaction is likewise the tool for PII and for user-deletion requests. Raw HTTP clients send `POST /v1/memory_stores/{memory_store_id}/memory_versions/{version_id}/redact`, while Python SDK users call `memory_versions.redact` for each affected version ID:

```python
client.beta.memory_stores.memories.delete(mem.id, memory_store_id=store.id)
client.beta.memory_stores.memory_versions.redact(version_id, memory_store_id=store.id)
```